It's the week before a charity's donor-letter drafting tool goes live, and a newly hired developer is listing the access to request. SPIRE admin rights are already granted. The open question is what is needed on Anthropic's side to let the tool use its workload identity with the Claude API.

Setting up Workload Identity Federation (WIF) with SPIFFE involves creating three kinds of object in the Claude Console: service accounts, federation issuers and federation rules. The person doing the setup needs permission to create all three for the charity's Anthropic organization.

The federation issuer is where the SPIFFE deployment's discovery URL (or its exported key set) is registered, and the federation rule is what matches the tool's SPIFFE ID. Control over SPIRE covers only the SPIRE half, so the Console permission belongs on the request list.